**`worktree.baseRef: "head"` inside a linked worktree**

The `"head"` value of Claude Code's `worktree.baseRef` setting makes new git worktrees branch from the current local `HEAD`. Which `HEAD` that means depends on where the session is. Inside a linked worktree, a secondary working copy of the repository, `"head"` resolves to that linked worktree's own `HEAD`. It does not resolve to the `HEAD` of the main checkout.

```json
{
  "worktree": {
    "baseRef": "head"
  }
}
```